"What is this access level actually allowed to do?" is a question that Nkechi, on a retailer's help desk, hears weekly about the company's Claude organization. She answers from old notes, and a developer colleague offers to fetch the answer with code.

The Anthropic Python SDK has a beta method that lists the permissions of an RBAC (role-based access control) role. It sits in the `permissions` resource beneath `rbac_roles`: `client.beta.organization.rbac_roles.permissions.list(rbac_role_id, **params)`. The call sends GET /v1/organizations/rbac_roles/{rbac_role_id}/permissions and returns `SyncPageCursor[BetaRBACRolePermission]`. The role's ID is the first argument, so the colleague runs one call for each role that Nkechi is asked about. Below, `client` is the SDK client and `params` stands for the method's keyword parameters.

```python
permissions = client.beta.organization.rbac_roles.permissions.list(
    rbac_role_id, **params
)
```